**Skipping the blocks that hold no file**

Only one kind of content block in a Claude Messages API response is of interest when fetching an Agent Skill's document. Python code passes over the others with two comparisons, written for the result types of current code execution tool versions, and records the ID from each output that it reaches:

```python
def find_file_id(response):
    file_id = None
    for block in response.content:
        if block.type == "bash_code_execution_tool_result":
            if block.content.type == "bash_code_execution_result":
                for output in block.content.content:
                    file_id = output.file_id
    return file_id
```

The doubly named list at the center of the search is `block.content.content`.